**What an app learns when someone signs in with Claude (Team and Enterprise plans)**

Signing in to other apps with Claude is a beta feature that lets a person use their Claude account to get into another app. On Claude Team and Enterprise plans, the information that passes to the app is small, and it describes the person's identity and their last login.

Two items go to the app on sign-in. The first is an ID. The second is a record of the user's most recent login to Claude, covering both when it happened and how. Two more items are conditional: the app receives the user's name and email address if it asks for them.

The user's work in Claude stays out of the exchange. The app does not get chats, projects, files, or memory. A project-tracking app that accepts a Claude sign-in can recognize a person by ID and, if it asked, greet them by name, but the sign-in gives it none of the conversations that person has had with Claude and none of the files they uploaded.

The organization's subscription stays out of the exchange too. An app that a user has signed in to with a Claude account can't use the organization's Team or Enterprise plan, and it can't bill that plan.

| Item | Does the app get it? |
|---|---|
| ID | Yes |
| Time and method of last Claude login | Yes |
| Name and email address | If the app asks |
| Chats, projects, files, memory | No |
| Ability to use or bill the plan | No |